**Resuming without a recap, and with the latest prompt shown**

Resuming after a conversation has been compacted no longer begins with a preamble recap before the work continues. When choosing what to resume, the picker displays the most recent prompt rather than the first, a switch that also fixed some titles showing up as `(session)`. These changes to resuming and to the `/resume` picker were made in Claude Code 2.1.69.